**`user_id` in Get Plugin Usage rows**

`user_id` is an optional field, typed string or null, on rows from the Claude API's Get Plugin Usage endpoint (`/v1/organizations/analytics/plugins`). It contains the tagged user identifier, which looks like `user_...`. The field is present only when the request grouped by `user_id`, that is, when it included `group_by[]=user_id`. The tagged form emitted here is also what the endpoint's `filter[]` parameter takes for its `user_id` dimension.